An indie game studio has an agent partway through a long refactor of its level editor when the lead decides to replace the GitHub credential that the agent uses. His first plan is to stop everything and begin again with a fresh credential.

With Claude Managed Agents (beta), a restart isn't needed. A session is the running instance of an agent, and each GitHub repository mounted in it is a session resource. After the session has been created, two management operations work on it while it runs: you can list its repository resources, and you can rotate their authorization tokens.

In the Python SDK, `client.beta.sessions.resources.list(session.id)` returns the resources with their IDs. `client.beta.sessions.resources.update()` then takes a resource ID, `session_id` and a new `authorization_token`. The set of mounted repositories is fixed, though: changing it requires a new session.